**Q: Does /review-contract also look at what happens after a contract ends? I believe it covers that and not only the ways to exit.**

Your belief is correct. For term and termination clauses, the /review-contract skill in Anthropic's legal plugin tells Claude to review the effects of termination, including data return, transition assistance and survival clauses, plus the wind-down period and obligations. It covers the exit routes as well. For termination for convenience, Claude checks availability, notice period and early termination fees. For termination for cause, it checks the cure period and what constitutes cause. The initial term, renewal terms, auto-renewal provisions and their notice periods complete the list.